# Lab exercise: add a theme, an output style and a command to a Claude Code plugin

Start with a plugin called `my-plugin` that already loads in Claude Code. After adding the files, run `/reload-plugins` or open a new session.

**Task 1: a color theme.** Create `themes/dracula.json`. Plugin themes follow the pattern `themes/<slug>.json` and share the format of the custom theme files in `~/.claude/themes/`.

```json
{
  "name": "Dracula",
  "base": "dark",
  "overrides": {
    "claude": "#bd93f9",
    "error": "#ff5555"
  }
}
```

Here `base` picks the dark preset, and the two `overrides` recolor the prompt accent and error text. Open `/theme` and look for "Dracula", taken from the file's `name`, in the same list as your personal themes. Try editing it there: since plugin themes are read-only, Claude Code writes your edit to a copy in your own themes directory.

**Task 2: an output style.** Write a file in the custom output style format, give it `name` and `description` frontmatter, and save it as `output-styles/<name>.md`. In `/output-style` it is listed as `<plugin>:<name>`, so its label begins with `my-plugin:`.

**Task 3: an executable.** Save the following as `bin/hello-plugin`, then run `chmod +x bin/hello-plugin`:

```bash
#!/bin/bash
echo "hello from my-plugin"
```

With the plugin loaded, ask Claude to run `hello-plugin` and read the line it prints in the Bash tool result. Be aware that claude.ai and Cowork won't install a plugin with a top-level `bin/` directory.

**If something is missing:** inspect `.claude-plugin/plugin.json`. An `experimental.themes` key means `themes/` is no longer scanned, and an `outputStyles` key does the same to `output-styles/`.